**Q: Our plugin is nothing but Markdown, with no hooks, settings or `allowed-tools`. How can the Claude Plugins API rate its `reach` as `privileged`?**

The text itself can trigger it. In the Plugins API (Claude Enterprise organizations), `reach` classifies how far the served version reaches. A version that is not `remote` (no MCP server, CLI, or equivalent) is `privileged` when any skill or command contains a shell command marked with `!`, because Claude Code can run such a command when it loads that text. Text that could turn into one once an argument or plugin option is filled in counts equally.

Other Markdown files can count too: any file named `SKILL.md`, for example, or every Markdown file if the server cannot tell which ones Claude Code would load.